**Q: We're a biotech about to try our first AI pilots. Does Anthropic offer a way to figure out how ready we are before we start?**

Yes. Anthropic's Enterprise AI Transformation Guide for Life Sciences includes the Life Sciences AI Adoption Index, a self-assessment that an organization fills in before its first pilots to find its starting point. The index is a table of readiness dimensions, such as executive commitment and data infrastructure, and you score your organization on each one. Every dimension is described at three levels: Building foundation (a score of 1–2), Growing capability (3–4) and Transformation ready (5–6). The guide frames the exercise as an honest assessment of where you stand, which it says successful adoption begins with.